**We already have a pile of service calls in our merchant agent. I assumed `/review-commerce-agent` would just start rewriting code for the first row I chose. Is there any prep first?**

There is one step first. Before the first code row is converted, the commerce-builder plugin's `/review-commerce-agent` command turns the agent's existing service calls into a subclass of `StorefrontBackend` or `MerchantBackend`, classes from the anthropics/commerce-agents reference. A row here is one line of the conversion table that compares your agent with that reference. The command gives its reason for wrapping the calls up front: it lets the rows land one at a time.